**I'm about to ship a Zoom web embed. I copied SDK names from the Zoom plugin's Meeting SDK Web runbook, so those should be safe to rely on, right?**

Not without checking. The Meeting SDK Web 5-Minute Preflight Runbook in the partner-built Zoom plugin for Claude warns that "SDK/API names can drift by version" and tells you to validate current names against the docs or raw docs before release. For the official docs it points to pages such as https://developers.zoom.us/docs/meeting-sdk/web/, and for the raw docs kept in the repository it lists paths such as `raw-docs/developers.zoom.us/docs/meeting-sdk/web/`. Compare the names in your code with those references before the release goes out.